**Q: I keep copying FFmpeg commands for my Zoom Video SDK raw captures without understanding them. Which flags matter, and what does each one say?**

Four flags describe raw YUV input, according to the Zoom Video SDK Windows raw capture guide in the partner-built Zoom plugin (anthropics/knowledge-work-plugins). `-video_size WxH` gives the frame dimensions, and these must match the captured frames. `-pixel_format yuv420p` selects the I420/YUV420 planar format, in which the Y, U and V planes are stored one after another. `-f rawvideo` marks the input as raw video with no container. `-framerate 30` sets an assumed frame rate, a value you supply yourself. All four appear together in the guide's MP4 conversion command, since a raw YUV file has no header to carry this information.